An external auditor has been handed a reconciliation workbook exported from TRES Finance and wants to confirm that no sheet was dropped before he starts his review. The workbook is the Ledger Reconciliation report, and the tres-report-advisor report catalog in the TRES Finance plugin for Claude Code lists 7 Excel tabs for it:

1. Summary
2. Inventory Reconciliation
3. Running Token Reconciliation
4. Running Fiat Reconciliation
5. Historical Token Reconciliation
6. Historical Fiat Reconciliation
7. Roll Forward Reconciliation

He can tick each name off against the file. Four of the seven form pairs, since both the Running and the Historical reconciliations come in a Token and a Fiat version. The other three, Summary, Inventory Reconciliation and Roll Forward Reconciliation, stand alone.